Anthropic-added text is text for Claude that Anthropic's servers can place in a `user` message, and this can happen in any remote session. The transcript that Claude Enterprise organizations retrieve through the Compliance API remote session endpoints handles it unevenly: part of the added text is left out, and the part that remains is not always marked. Words in a `user` message therefore may not all come from its sender.